Two files sit open in a biotech analyst's notebook: a single-cell dataset made last year and a new tissue slide. Their gene lists differ, and he wonders whether that matters before he starts estimating the cell mixture in each spot.

It does. DestVI, the scvi-tools deconvolution method, requires gene overlap between the single-cell reference and the spatial data. The scvi-tools skill in Anthropic's bio-research plugin handles this in its data preparation step, before any model is trained. It intersects the gene names of the two AnnData objects, prints how many are shared, and subsets both objects to that list:

```python
common_genes = adata_sc.var_names.intersection(adata_spatial.var_names)
print(f"Common genes: {len(common_genes)}")

adata_sc = adata_sc[:, common_genes].copy()
adata_spatial = adata_spatial[:, common_genes].copy()
```

Here `adata_sc` is the reference and `adata_spatial` is the Visium data. The CondSCVI reference model and DestVI are then trained on these subsetted objects.